A ski-resort snow-report service is being rewritten from Java to Go, and the one call that asks Claude Opus 4.6 for a summary has to be translated line by line. Both versions use Anthropic's SDKs on Amazon Bedrock's `bedrock-runtime` endpoint, with the `us.` prefix that selects US regional routing.

Java chains builder methods:

```java
var message = client.messages().create(
    MessageCreateParams.builder()
        .model("us.anthropic.claude-opus-4-6-v1")
        .maxTokens(256)
        .addUserMessage("Hello, world")
        .build()
);
```

Go fills in a struct and passes a context first:

```go
message, _ := client.Messages.New(context.Background(), anthropic.MessageNewParams{
	Model:     "us.anthropic.claude-opus-4-6-v1",
	MaxTokens: 256,
	Messages: []anthropic.MessageParam{
		anthropic.NewUserMessage(anthropic.NewTextBlock("Hello, world")),
	},
})
```

Where Java's `addUserMessage` accepts a string, the Go version wraps the text in `NewTextBlock` inside `NewUserMessage`. The request must reach a region that `us.` covers. Claude Opus 4.6 also doesn't support API version `2026-10-21` on Bedrock, so the Go SDK should be pinned to an earlier major version.